A plain request like "create an A record pointing example.com to 1.2.3.4" or "show VPS metrics for the last 24 hours" is how a user works with Hostinger from Claude Code. Other suggested prompts are "deploy this Next.js app to example.com" and "deploy my static site to Hostinger". No command syntax has to be learned, because Claude selects the matching tool or deployment skill. This is the usage model that the listing for the Hostinger Connector plugin describes.